**What doubling the cost bought on coding tasks**

A team running Claude Sonnet 5.5 at its default effort of `high` might ask what roughly double the spend would buy on the Claude Platform. On Anthropic's 478-problem SWE-bench Pro subset, the answer was a solve rate about 5 percentage points higher, with slightly more work done on each task. That result came from Claude Opus 5.5 at `medium`, which is its own default for effort, the setting that exchanges cost for intelligence. Costs were priced as a customer's organization is metered, and the benchmark is public, so recall from training is not ruled out.